**Help desk reply: "I resumed the agent, and things still look wrong"**

*The question.* Risk detection flagged one of our agents in Claude Managed Agents. I paused it, turned off some tools, and resumed it. A stopped session hasn't moved, an older session still has a tool that I removed, and now the agent shows as paused again. What did I miss?

*The reply.* Each of these matches how the feature works.

The idle session is waiting. Resuming lets new sessions start again, but a session that the pause stopped continues at its next message. Its sandbox is a separate matter: the pause ended the sandboxes of all the agent's sessions, and resuming doesn't restore them.

The leftover tool is there because editing the agent doesn't change sessions that already exist. They keep the tools that they started with. Interrupt whichever sessions are running, then update the tools of each session or archive it. Think before archiving, since it is permanent and the session can lose its files.

For the second pause, check whether automatic pause is turned on. With that setting on, the next check can pause an agent again after an administrator has resumed it.

One item you didn't mention also belongs to the cleanup. If any coordinators or clients pin the agent's old version, update them as well. In the normal order, all of this session and version work happens after the fix and before you click **Resume**.